**Q: I've come up with my own way of measuring my project's impact. I assume I should first argue why the usual measures fall short before I introduce it. Is that the recommended order?**

Yes, that is the first step. The scientific-problem-selection skill in Anthropic's bio-research plugin lays out a four-step procedure in its Optimization Function Selection reference:

1. Explain why standard metrics are insufficient.
2. Define your proposed metric clearly.
3. Provide a value creation index, which has two axes.
4. Show how your project scores on those axes.

The two-axis form matches the skill's standard frameworks, each of which also pairs two measures. Basic science, for example, pairs how much was learned with how general the object of study is.